**Q: How do I call the debug skill in the Zoom plugin, and what do I type after it?**

Type the slash command followed by a description of the problem. The `debug-zoom` skill in the partner-built Zoom plugin for Claude (in the anthropics/knowledge-work-plugins repository) documents its usage as:

```text
/debug-zoom $ARGUMENTS
```

`$ARGUMENTS` stands for whatever text you add after the command. The skill's argument hint tells you what that text should be: `<symptoms, error, or failing flow>`. You can therefore describe what you are seeing go wrong, paste the error you received, or name the part of your Zoom integration that stopped working. Any one of those three fits the hint.